Automation, Augmentation, and Agency are the three ways of engaging with AI named in "AI Fluency: Framework and foundations," an open online course on Claude Academy. Telling these three apart is one of the course's learning objectives. They are a separate list from the course's 4D framework, whose four competencies are Delegation, Description, Discernment, and Diligence.